The privilege-log-review skill in Anthropic's claude-for-legal litigation-legal plugin names four kinds of log entries as confidently privileged (✅, designation kept, no flag). They are client communications with outside counsel seeking or providing legal advice, with no third parties copied; client communications with in-house counsel that are clearly legal rather than business advice, with no third parties; work product created in anticipation of litigation, by or for counsel; and communications within the control group about legal strategy. The ✅ tier is unavailable for in-house communications when the jurisdiction is non-US or the matter touches EU regulators.